Most of the Enterprise Admin Console's Claude Code JSON doesn't reach Claude Desktop's SSH and WSL sessions, or Code sessions on computers whose managed settings lack `"parentSettingsBehavior": "merge"`. Five `env` variables for telemetry and Web Fetch are an exception in Claude Desktop 20.24353.0 or later, although a launcher on the host can drop them in SSH and WSL sessions. Code sessions follow all five: `DISABLE_TELEMETRY`, `DO_NOT_TRACK`, `DISABLE_ERROR_REPORTING`, `CLAUDE_CODE_DISABLE_NONESSENTIAL_TRAFFIC`, and `CLAUDE_CODE_DISABLE_WEB_FETCH`.